Part 2 of the cold-start-interview skill in the ai-governance-legal plugin, from Anthropic's claude-for-legal GitHub repository, is titled "Regulatory footprint" and is allotted 2-3 minutes. It opens by asking, "Which regulations are actually on your radar? I don't want to assume — tell me what's real for you." The user's answer becomes the stated regulatory scope that two other skills depend on. `/reg-gap-analysis` diffs new regulations against that scope, and `/policy-monitor` only watches the regimes the user has marked as in scope.